**Why gateway models don't appear under `/model` in Claude Code**

You open the `/model` picker in Claude Code behind your organization's LLM gateway (its proxy to the model provider), and the gateway's models are absent. There are two possible causes. First, Claude Code's built-in list may not know the gateway's model names. Turn on gateway model discovery, which applies to IDs that contain `claude` or `anthropic`, or supply the names through the model configuration variables. Second, a custom lineup may be displayed in place of the built-in options. That lineup comes from `modelPicker`: put the gateway models into it yourself, or have your administrator do so if it arrives through managed settings.